Suppose you read a Claude Tag Bundle's instructions, a colleague's script edits them, and you then send your own update. The colleague's edit is overwritten, since the beta Claude Tag API for Claude Enterprise organizations offers no precondition on any request and keeps the most recent write. The same holds for a Claude Tag setting. If the other edit instead overlaps with your in-flight request, the response you receive can be a conflict error with status `409`.